**Q: Why does vetting a new server cert for our Claude Enterprise MCP tunnel involve an Owner at all? All my OpenSSL checks pass.**

Those checks compare only local files, so they can't show that your certificate authority (CA) is active on the tunnel. To confirm it, print the SHA-256 fingerprint of `ca.crt` and have an Owner find it under **Certificates** on the tunnel's page. You can skip this only if you added the CA earlier in the same task.

Should the CA turn out not to be active, the remedy depends on the cause. A CA that was never added needs adding, and one that was revoked or has expired needs replacing.